**I'm new to Claude Cowork and keep seeing the word "plugin." Does every plugin have to contain skills, subagents and connectors all together?**

No. A Claude Cowork plugin can include any combination of the three. The plugin itself is a single installable package built around a specific job, and it bundles whichever pieces that job calls for. Skills are step-by-step playbooks that Claude loads when a task matches. Subagents are purpose-built assistants for specific kinds of work. Connectors are the MCP integrations the plugin depends on, such as Salesforce or Slack. A plugin might carry only a skill, or it might carry all three kinds of component.